**Q: One square image is enough, right? I can stretch it to fit Stories.**

The ad-manager skill in Anthropic's Small Business plugin advises against that. It tells Claude to generate at least two sizes, the square and the vertical. In its size list, the square feed image is 1080 x 1080, and the slot for Stories, Reels and TikTok is 1080 x 1920. The skill gives two reasons for the minimum. By its account, vertical placements are where most of the cheap impressions (times an ad is shown) live, and a square image stretched into a vertical slot "looks like a mistake."